Tomás pays for Claude Pro and is building a bot that writes match recaps for his amateur football league. He has heard that Claude subscribers get monthly money toward the Claude API, and he hopes to use it for this weekend's fixtures.

His plan doesn't qualify. The monthly API credits come with Claude Max, Ultra, and Team plans only; Free, Pro, and Enterprise plans aren't eligible.

Holding the right plan is also not the whole test. The eligible plan must be active and in good standing, and new subscribers can claim credits only after 7 days on an eligible plan. A brand-new Max subscription bought on Friday would therefore not put credits behind Saturday's recaps. If Tomás wants the league bot to run on included credits, he needs an eligible plan and should allow for that 7-day wait before claiming.